# Can this plugin be released from CI, and where does setup begin?

Answer these questions in order before you automate releases with the Plugins API. The API serves Claude Enterprise organizations, not Claude Platform (Claude Console) organizations or those with HIPAA readiness enabled.

**1. Does the organization own the plugin?** The release workflow, in which CI uploads each tagged build and decides when it is served, needs an organization-owned plugin.

**2. Is its marketplace `manual`?** A marketplace that synchronizes from Git takes no uploads, so it cannot be a pipeline target.

**3. Does the Enterprise Admin API key carry both scopes?** It needs `read:plugins` and `write:plugins`.

**4. Does the plugin exist yet?** The one-time setup has four steps: find the marketplace, create the plugin, check the scan of the version to serve, and pin the plugin. Per-build steps follow.

- *Not yet:* begin at step 1. List candidates with `GET /v1/organizations/plugin_marketplaces?owner_type=organization&source=manual`, then send the chosen ID as `marketplace_id` on `POST /v1/organizations/plugins`. Leave that field out to use the library marketplace.
- *Yes, in a `manual` marketplace:* choose the version that members should get, save its ID, and begin at step 3. This holds whether or not the plugin is pinned already.

**5. Are you ready for a permanent pin?** A pin holds members on one version while new builds are checked, because later uploads are stored but not served. Set it like this:

```
POST /v1/organizations/plugins/{plugin_id}
{"served_version_id": "<the version you want served>"}
```

Send the request even when that version is already the served one. On a plugin that is already pinned, it sets the pin through the API regardless of how it was set earlier. Unpinning does not exist, so from then on every build that should be served has to be promoted.